**Allowing a model that Claude apps gateway refused**

To let a developer use a model that Claude apps gateway rejected, change the list named in the error. An `availableModels` refusal is resolved in the `managed` policy that supplies that developer's list, while a `deniedModels` block requires editing each policy that applies. When the message cites the operator's model allowlist, the key to update is `models`. The text `refused by this gateway:` is different, since the developer corrects the offending request field. All four cases arrive as a `400` whose message opens with the path of the refused field, for example `tools.0.model:`.